**Reviewing a PR that bumps the Anthropic TypeScript SDK by one minor version. Can the type definitions change incompatibly in a bump that small?**

Yes, they can. The `@anthropic-ai/sdk` package generally follows SemVer (semantic versioning) conventions, but it makes a few exceptions in which a backward-incompatible change ships in a minor version. One of them covers changes that affect only static types, the definitions that TypeScript checks your code against, without breaking runtime behavior. Code that is annotated with SDK types such as `Anthropic.MessageCreateParams` or `Anthropic.Message` relies on those definitions, so run the type checker on the PR before merging it. Under this particular exception the types may differ, while what the SDK does at runtime stays intact.